**Stale views higher up in a Claude conversation**

Scrolling back through a Claude conversation may reveal an older project board or list that no longer matches the service. Claude leaves that earlier app in place when it responds to a request for different content by adding a fresh one. Because the older view may be outdated, a user should do their clicking, filtering, and editing in the most recent one. This is how apps from interactive connectors behave, these being the connectors that display a service's app in the chat.